The listing-from-photo skill in the Claude marketplace plugin Create Listing for Etsy creates a complete Etsy listing from a product photo or a few facts. The listing has a title, 13 tags, a description and a category. After approval, the skill saves the listing as a draft.